Twenty minutes felt about right, so a ferry operator's developer hard-coded that pause between sending route descriptions to Claude in bulk and reading the rewritten versions. The number is a guess, and nothing in the C# program confirms that the work has finished.

The Message Batches API reports this itself. In the Anthropic C# SDK, the batch object has a `ProcessingStatus` property, and the completion signal is the value `"ended"`. The property is compared directly with that string, and `ResultsStreaming`, the method that reads output, is called only after the status is reached:

```csharp
while (batch.ProcessingStatus != "ended")
{
    await Task.Delay(TimeSpan.FromSeconds(60));
    batch = await client.Messages.Batches.Retrieve(batch.ID);
}

await foreach (var item in client.Messages.Batches.ResultsStreaming(batch.ID))
{
    Console.WriteLine(item.CustomID);
}
```

An ended batch still needs per-request checks, because each `item.Result` may be succeeded, errored, canceled or expired.